External use in Anthropic's Cyber Verification Program (CVP) means serving customers through a managed service or a constrained product. In a managed service, staff use Claude and customers receive only reviewed deliverables. In a constrained product, customers use a defensive security tool without directing the model or seeing its raw output. The applicant must be an Owner or Primary Owner of a Claude account, or an Admin of a Claude Console account, and that account must already be approved for CVP. Applications for unconstrained products, such as ones where customers can prompt the model, aren't available yet.